`agent.thread_context_compacted` marks a moment in a Claude Managed Agents session when the conversation history was summarized so that it would fit the context. A client that sees this event type knows that summarization took place. The event includes a `pre_compaction_tokens` value, which lets the developer judge how much was squeezed, along with an `id` and a `processed_at` timestamp.